Sofia, new to building agents, has set up a travel-planning assistant with a helper that compares flights. She knows how her Python code starts the assistant, and she keeps hunting for the line where her code should start the helper too.

In Anthropic's Agent SDK for Python, she doesn't write that line. The developer defines both kinds of agent, but each is invoked by a different party. The main agent, the one that a person talks to, is defined through `ClaudeAgentOptions`, and Sofia invokes it herself with `client.query()`. Her flight helper is a sub-agent, a worker for the main agent. She defines it through `AgentDefinition`, and the main agent is the one that invokes it, by calling the `Task` tool:

```
Task(subagent_type="...", prompt="...")
```

Her part is to write the two definitions and call `client.query()`.